Nobody at a parking-reservation startup fully trusts the wiki table that lists the secrets its services use to call Claude. People update it by hand after visiting the Claude Console, and it drifts within days. A backend developer would prefer a program that looks after those secrets directly.

The secrets are Developer API keys, the keys that call Claude in one workspace or several. In a Claude Console organization, the Admin API can manage them, alongside members and workspaces.

The program needs an administrative credential before it can start. A Console Admin API key manages the whole organization, and only an admin can create one, so the developer asks an admin for it. The program then calls the Admin API to manage the organization's Developer API keys, which removes the dependence on the hand-edited table.